**Missing hooks, plugins, and MCP servers from an organization's server-managed settings**

An organization's restrictions take effect in `claude -p`, the Agent SDK, or the VS Code extension, while its hooks, environment variables, helpers, plugins, and allow rules have no effect. The MCP servers defined in its server-managed settings don't load there, nor in any other session. Claude Code behaves this way from version 2.1.337, and not in earlier versions, when the computer's managed settings list organizations and this one isn't among them. The list is `allowedAdminConsoleOrgUUIDs`.